Forlex builds AI for the legal sector. In Anthropic's announcement of Claude via AWS AI Factories, Forlex said that law firms in Brazil face strict professional confidentiality obligations and data protection rules, so many need sensitive client data to stay within their own data centers. It called AWS AI Factories "a natural next step in our partnership" with AWS, one that lets it bring frontier AI like Claude to high-stakes legal work without compromising data sovereignty.